**`user_profile_billing_not_authorized` after a connection ends**

`user_profile_billing_not_authorized` is the Claude API's refusal of a request that tries to bill a customer whose Claude Platform OAuth (beta) connection has ended. A connection is the customer's approval for an app to charge Claude API requests to the customer's organization. Its tokens stop working at the same point. One exception applies: an access token from a connection approved with the deprecated `org:billing_attribution` scope might work until it expires.